A backend developer at a logistics company writes server code in TypeScript and wants to call Claude from it. Her team also works on Google's cloud, so she wonders whether one install covers every platform. The GitHub repository anthropics/anthropic-sdk-typescript holds the official TypeScript SDK for the Claude API, published as `@anthropic-ai/sdk`:

```sh
npm install @anthropic-ai/sdk
```

The SDK has two layers. Generated code forms the base, and hand-written helpers, streams, tool runners, credentials and middleware sit on top of it. The clients for particular platforms share the repository but are released as separate packages. They live in `packages/{aws,bedrock,foundry,google-cloud,vertex}-sdk`, which expands to five directories: `packages/aws-sdk`, `packages/bedrock-sdk`, `packages/foundry-sdk`, `packages/google-cloud-sdk` and `packages/vertex-sdk`. She therefore looks for her platform's client among those packages, each released apart from `@anthropic-ai/sdk`.